An infrastructure engineer at a media company has been asked to manage the company's own storage locations for its Zoom-based video product through code, including removing one that is no longer wanted.

The Zoom Video SDK API groups these calls under Bring Your Own Storage (BYOS), tagged "Byos Storage" in the Zoom plugin's Video SDK API reference. Six operations cover it, on three paths:

```
PATCH  /videosdk/settings/storage
GET    /videosdk/settings/storage/location
POST   /videosdk/settings/storage/location
GET    /videosdk/settings/storage/location/{storageLocationId}
PATCH  /videosdk/settings/storage/location/{storageLocationId}
DELETE /videosdk/settings/storage/location/{storageLocationId}
```

The first call updates the BYOS settings themselves. On the `location` path, GET lists the storage locations and POST adds one. With a `storageLocationId` appended, GET reads that location's detail, PATCH changes it and DELETE deletes it. To retire the old location, the engineer sends DELETE with its `storageLocationId`, which is operation `byosStorageDetailDelete`.